A founder of a small biotech is the owner of its Claude Team organization. Her regulatory colleagues have tailored a protocol-drafting package to their process, and she needs to add it at the organization level in Claude.ai.

The package is the Clinical Trial Protocol Draft Generation demo skill, distributed as the `clinical-trial-protocol-skill` ZIP file. An organization owner on a Team or Enterprise plan adds it by opening the organization's skills and plugins, selecting the add button at the top, and uploading the skill zip file. Two things come earlier. The sample skill should be reviewed thoroughly and edited to fit the organization's workflows. She should also open Organization settings, search for "Skills", click the first result, and make sure the skills and code execution switches are both on.